**Q: How can I tell whether a request will fit before I actually send it to Claude?**

Use the token counting API. It estimates the token usage of your messages before they go to Claude, so you can compare the result with your model's context window, which is up to 1M tokens depending on the model.

Leave space for the reply as well, because the window holds both the conversation history and the new output. Checking first helps you avoid two outcomes on the Claude API. Input larger than the window returns a 400 `invalid_request_error` ("prompt is too long") on every model. On Claude 4.5 models and newer, generation that runs into the limit stops with `stop_reason: "model_context_window_exceeded"`.